**Sufficient funds for a Claude purchase**

Sufficient funds means that the payment method can cover the total amount of the Claude purchase from Anthropic. A shortfall is one of the common factors that may contribute to a card decline, so verifying the funds is a standard troubleshooting step. For anyone unsure about their account balance, Anthropic recommends contacting the bank directly for assistance.